**Contents of the Anthropic managed guide for Google Cloud**

The guide called "Claude Models on Google Cloud (Anthropic managed)" explains how to set up the account and how to make a first request. It is published at https://platform.claude.com/docs/en/build-with-claude/claude-models-on-google-cloud/anthropic-managed. The offering it describes is one of two ways to use Claude through a Google Cloud project: Anthropic operates the Claude API, requests follow the Claude API format with `model` in the body and an `anthropic-version` header, and billing runs through Google Cloud Marketplace.